**Q: In-house counsel here. Must I pick a matter before running marketing-claims-review?**

Not by default. The marketing-claims-review skill in the product-legal plugin of Anthropic's claude-for-legal repository checks `## Matter workspaces` in the practice-level CLAUDE.md. For in-house users, `Enabled` defaults to `✗`, so the skill works from practice-level context and the matter machinery stays invisible. Things change only if matter workspaces are enabled and no matter is active. In that case the skill has Claude ask which matter the work is for, and you either switch to one or say `practice-level`. The switch command is:

```
/product-legal:matter-workspace switch <slug>
```